**Holding your own record of what the transparency log said**

The best evidence about Anthropic's Access Transparency transparency log (beta) is your own copy of its signed checkpoints, kept in storage under your control, perhaps one per day. An archived checkpoint binds the log long afterward: unless a consistency proof connects its tree size to the checkpoint currently served, verification fails. To build the archive, use `axt-verify --save FILE`, which records the verified checkpoint verbatim. To test the log against an archived copy, hand it to a later run with `--from FILE`.